**Which tool a timeout points to**

A 325-second cutoff applies, in the latest version of the SDK, to tools other than `bash` and MCP tools when `EnvironmentWorker` or the session tool runner runs them. Roughly 5 minutes is what a `bash` call gets. Roughly 4 minutes goes to an MCP tool, or about 5 if its server keeps streaming the response, unless the call becomes an MCP Task, which has a different limit. No limit of its own applies to a custom tool call that your code answers without those two SDK helpers. These values hold for async tools in Claude Managed Agents (beta).